**Q: We have no mainframe and no .NET, just some aging Java and Python services. My understanding is that the AWS Transform plugin only does big platform migrations, so it's useless for us. Right?**

That understanding is mistaken. Alongside its platform migrations, the AWS Transform plugin in the Claude marketplace upgrades language versions for Java, Python, and Node.js, and it upgrades AWS SDK versions too. Your Java and Python services fall within what its listing describes. One of the listing's example prompts is "upgrade Java to version 21", which it labels as a way to upgrade language and SDK versions. You would give Claude a request of that kind to begin the work.